Claude Code's own delegation instruction, the guidance it adds about handing work to subagents on Claude Opus 5, is conditional. It is included only when the `claude_code` system prompt preset is in use. With a custom system prompt, or with the system prompt omitted, Claude Code does not add it. The developer then has to write one, for example an instruction that limits subagents to large, genuinely independent, parallelizable tasks and keeps spawn counts low.